**What kinds of tools does Anthropic's Legal Productivity Plugin connect to? Full list, please.**

There are nine connector categories in the Legal Productivity Plugin, found in Anthropic's knowledge-work-plugins repository. Each has a placeholder that the plugin's files use in place of whatever tool the user connects:

- Calendar: `~~calendar`
- Chat: `~~chat`
- Cloud storage: `~~cloud storage`
- CLM: `~~CLM`
- CRM: `~~CRM`
- Email: `~~email`
- E-signature: `~~e-signature`
- Office suite: `~~office suite`
- Project tracker: `~~project tracker`

Note that `~~CLM` and `~~CRM` are written in capitals, and the other seven placeholders are lowercase.